**Matching either word in a Salesforce search**

Finding records that match one word or another in Salesforce requires writing the operator out, as in `{acme OR apex}`. Placing words side by side, as in `{acme west}`, means AND instead. A term that contains punctuation needs a further step: any of `? & | ! { } [ ] ( ) ^ ~ * : \ " ' + -` gets a backslash (`\`) in front of it. Both rules apply to the term in a SOSL `FIND {term}` statement, as documented by the Salesforce plugin's API reference in Anthropic's claude-tag-plugins repository.